**Q: Are the screenshots in computer use optional? They look like a debugging extra I could drop.**

No, they are essential to how computer use works. Computer use is the setup in which Claude operates an interface through a computer tool, doing things like typing text and clicking buttons. Each time Claude performs one of those actions, it immediately gets back a screenshot so that it can understand what happened. In one example, Claude uses the computer tool to type "Did you read @", and the screenshot returned to it shows "Did you re" in the page's text box. That image is how Claude learns the actual state of the screen, so it should be treated as a core part of the loop rather than a nice-to-have.